`eager_input_streaming` is a per-tool field at the top level of a Claude API tool definition, next to `name`, `description` and `input_schema`. When it is `true` in a streamed request, that tool's input is sent as it is generated, with no buffering. This `write_file` tool shows the placement:

```json
{
  "name": "write_file",
  "description": "Write text to a file",
  "eager_input_streaming": true,
  "input_schema": {
    "type": "object",
    "properties": {
      "path": {"type": "string"},
      "contents": {"type": "string", "description": "Full file contents"}
    },
    "required": ["path", "contents"]
  }
}
```